The head of content at a software firm for dental clinics has forty article ideas and time for far fewer. Search volume alone will not settle the order, since some popular topics have little to do with what the firm sells and others would take weeks to write. She also wants a clear way to judge each piece when it is done.

Search Console Skills, the Claude marketplace plugin from Automations.app, has a skill named `sc-content-investment-brief`. Its listing states that it builds an editorial investment queue using four things: Search Console opportunity evidence, business relevance, effort and measurable acceptance criteria. These line up with her concerns. Opportunity evidence comes from Search Console, relevance covers fit with the business, effort covers the work involved, and the acceptance criteria are measurable ones.